Priya sells hand-poured candles on Etsy and keeps missing the moment to get her shop ready for holidays. She wants to know when to begin, which candles suit which occasion, and how the tags, the search words attached to each listing, should change.

Seasonal Planner for Etsy, a plugin listed in the Claude marketplace, covers those three questions. It helps Etsy sellers plan seasonal listings by showing when to prepare for Christmas, Valentine's Day, Mother's Day, Halloween and other US holidays, which of their listings fit, and which tags to change before and after. The holidays it names are US ones. To get it, Priya opens the plugin's marketplace page on claude.com and chooses "Add to Claude".